Background commands, monitors and wakeups in a Claude Code SDK session are ended after the host has gone, provided that no subagent is running. Version 2.1.333 introduced this behavior, together with `keep_alive` lines in stream-json output. Anyone who does not want SDK sessions to end that background work can opt out by setting `CLAUDE_CODE_PRINT_BG_WAIT_CEILING_MS=0`.